**Recognizing `"user_profile_deleted"` in a Claude API response**

The string `"user_profile_deleted"` in a Claude API response marks the object as the result of deleting a user profile. It is a fixed value that never varies between deletions. It appears in the `type` field of the `DeletedUserProfile` object, which the Delete User Profile endpoint sends back after a `DELETE` request to `/v1/user_profiles/{user_profile_id}`.